Adding Claude Science app work to Claude is done computer by computer. A user who ran the standalone Claude Science app on several computers repeats the steps on each one: quit the app, open claude.ai/move-claude-science, choose the **orgs** folder inside the Claude Science folder, and choose the projects to add. App work can't be added from a phone.